**Getting an error rather than a different model**

When Google Cloud's Agent Platform (formerly Vertex AI) reports your session's model as unavailable in the project or region, Claude Code can carry on with a substitute. To have such rejected requests fail, two things are needed. First, remove any fallback model chain you configured, since Claude Code would go to that fallback regardless. Second, disable the automatic switch with this environment variable:

```bash
export CLAUDE_CODE_DISABLE_MODEL_ACCESS_FALLBACK=1
```